A platform engineer at an online furniture retailer is scripting the directory setup that lets product-description jobs on Azure call Claude with their own identities. She wants repeatable commands in place of portal clicks.

Workload Identity Federation (WIF) with the Claude API needs a token audience in Microsoft Entra ID: an app registration that workloads request tokens for. Three commands create it:

```bash
APP_ID=$(az ad app create --display-name claude-api-federation --query appId -o tsv)

az ad app update --id "$APP_ID" \
  --identifier-uris "api://$APP_ID" \
  --set api.requestedAccessTokenVersion=2

az ad sp create --id "$APP_ID"
```

The first command creates the registration and stores its ID in `APP_ID`. The second sets the `api://<APP_ID>` identifier URI and requests v2.0 access tokens. The third creates the service principal, which makes the audience resolve in the tenant. Entra issues tokens only for an audience that has both the registration and the service principal.